# Decision Guide: Checking Input and Work in a Slash Command

Authors of Claude Code slash commands can match a need to a template in the advanced-workflows reference, which belongs to the command-development skill of the plugin-dev plugin in Anthropic's claude-plugins-official repository.

**If users should be able to type short names,** use argument transformation. A `case "$1" in ... esac` statement expands the first argument: the example maps `d|dev` to development, `s|stg` to staging and `p|prod` to production. Unknown input is not rejected, because the last branch keeps it as typed:

```markdown
  *) ENV="$1";;
```

**If only certain values are acceptable,** use argument validation. The command compares `$1` with an allowed list, and on a mismatch it reports the invalid value, prints the valid options and exits.

```markdown
valid_envs="dev staging production"
if ! echo "$valid_envs" | grep -w "$1" > /dev/null; then
```

**If several checks should run at the same time,** use the Parallel Execution Pattern, in which one command coordinates multiple simultaneous operations. Its template declares `allowed-tools: Bash(*), Read` and launches code quality checks, security scanning, a dependency audit and performance profiling together. It polls each process to report progress and finishes with a summary plus collated results from all checks.

**If a later step depends on an earlier one passing,** use Graceful Failure. The template deployment command runs its tests and checks the exit status:

```markdown
!`npm test`

if [ $? -ne 0 ]; then
```

When the tests fail, the command pauses for user input and presents three choices: fix the tests and retry, skip the tests (marked "NOT recommended"), or abort the deployment. The build step goes ahead only if the test step succeeded.